`bot_installed` and `app_deauthorized` are the Zoom Chatbot API webhook events that report a bot's addition and its removal. As described by the Team Chat webhook events reference in the partner-built Zoom plugin, from Anthropic's knowledge-work-plugins GitHub repository, `bot_installed` is sent when the bot is added to an account. The other event, `app_deauthorized`, is sent when the bot is removed or the app is deauthorized.